**A five-minute tool list cache in MCP**

Consider a Model Context Protocol (MCP) client that may keep a tool list for 5 minutes. Two minutes after receiving it, the client needs the list and reads it from its cache without contacting the server. Three minutes after that, the time is up, so the next need for the list leads to another `tools/list` call. SEP-2549 (created 2026-04-09, status Final) shows this sequence with the five minutes expressed in milliseconds in the `ttlMs` field:

```
{ tools: [...], ttlMs: 300000 }
```

Binding requirements are found in the current MCP specification.